**We're going to miss the MCP soft freeze by about a week. Will the release slip for us, and if not, do we start over from scratch?**

Neither happens. SEP-3398 (accepted 2026-10-14) does not move a Model Context Protocol release date for unfinished proposals. Soft freeze, 2.5 months before release, is when included SEPs must be Final and merged.

What follows depends on status. An accepted proposal that misses finalization stays Accepted and is tracked for a later release. One still awaiting a decision keeps its status and returns to the review queue. A rejected one follows the existing rejection and resubmission process.

Deferral alone doesn't mean repeating the acceptance vote, though a material redesign needs renewed review. Inclusion in a later cycle still depends on readiness and that cycle's scope.